**Q: html-plan `doc-schema`: existing shape vs. changed shape. Syntax?**

For a shape that exists, cite it in html-plan's data-shape block with `src="path" lines="a-b"`, which fills the block from the file. For a change, add the `diff` attribute, then start added lines with `+`, removed lines with `-`, and every other line with a space:

```html
<doc-schema id="table" lang="sql" diff title="scheduled_messages">
<script type="text/plain">
 CREATE TABLE scheduled_messages (
   id       uuid PRIMARY KEY,
-  state    text NOT NULL,
+  status   text NOT NULL CHECK (status IN ('scheduled','sent','failed')),
   send_at  timestamptz NOT NULL
 );
</script>
</doc-schema>
```

Someone reading the plan can comment on a single line or press **Edit**. Their edit comes back as a diff.